When every retry against the Claude API returns 429 and the responses carry no `retry-after` header, per-minute traffic may not be the problem. That pattern matches an organization that has reached its usage tier's monthly spend cap. Backing off and resending does not clear the condition, because requests fail until access resumes. Retry logic should treat this spend-cap 429 separately from one caused by request or token rates.